**`configuration.query` on BigQuery's `jobs.insert`**

`configuration.query` is the object that defines a query job when it is submitted through `jobs.insert`, BigQuery's asynchronous submit method. The bigquery-api skill in claude-tag-plugins shows it holding `query`, `useLegacySql`, `parameterMode`, `queryParameters`, `destinationTable`, `createDisposition`, `writeDisposition`, `priority`, `allowLargeResults`, `maximumBytesBilled` and `defaultDataset`. By contrast, `dryRun`, `labels` and `jobTimeoutMs` sit one level up, directly in `configuration`. A shortened example shows the nesting:

```json
{
  "configuration": {
    "query": {
      "query": "SELECT ...",
      "useLegacySql": false,
      "priority": "INTERACTIVE"
    },
    "dryRun": false,
    "labels": {"team": "data"},
    "jobTimeoutMs": "600000"
  }
}
```